**Surfaces that use Claude Code cloud environments**

Claude Code cloud environments, the configurations that cloud sessions run in, are the same no matter where a cloud session is started. They apply to six surfaces: the Desktop app, the Claude mobile app, the browser at claude.ai/code, the terminal with `claude --cloud`, cloud scheduled tasks, and Claude Tag. Every one of these surfaces can also route to a self-hosted environment.